**Estimating input size when history has to stay**

A farm irrigation planner runs multi-day soil-moisture forecasts as async tools. One forecast was unfinished (latest `tool_result` at `status: "running"`) when threshold compaction on Claude's Messages API (beta header `compact-2026-01-12`) produced its `compaction` block, so the app must keep sending every original message before the block. The developer's estimate assumes all of that text counts again.

It doesn't. If the block has a summary, only two things among those retained messages count toward input tokens: the running call and its latest result. Claude still receives both, so the forecast remains visible alongside the summary.

That reduced count depends on the block having a summary. Accepting results doesn't: with the messages kept, the call takes its later `tool_result` blocks as usual, whether or not the block contains a summary.